A developer supporting a finance team wants to know how numbers get pulled out of an uploaded workbook, and what happens if that extraction breaks.

The tres-report-analyzer skill of the TRES Finance plugin for Claude Code extracts data from a TRES XLSX file with the Python script `scripts/analyze_report.py`, run like this:

```bash
python /path/to/skill/scripts/analyze_report.py "/path/to/uploaded/file.xlsx" --output /path/to/output.json
```

The first argument is the uploaded workbook, and `--output` sets where the script writes a JSON file of extracted metrics.

A failure does not end the review. If the script fails, or does not yet support the report type, the skill tells Claude to fall back to reading the file directly with openpyxl and performing the analysis inline. The developer can therefore expect either the script's JSON metrics or an inline analysis of the same spreadsheet.